**Does an older tunnel certificate script still run?**

A team may already have a script that reads an MCP tunnel's certificates by sending `anthropic-beta: mcp-tunnels-2026-05-19` under the `org:manage_tunnels` scope. Such a script goes on working while the migration window is open and stops when the route it calls is taken away afterward. That route is the deprecated Admin API beta endpoint List Tunnel Certificates, `GET /v1/organizations/tunnels/{tunnel_id}/certificates`, which `/v1/tunnels` on the Claude API has superseded.